**Decision guide: where a Claude Code plugin marketplace comes from**

A plugin marketplace is where Claude Code finds plugins to install. Releases 2.1.229 (August 12, 2026) and 2.1.232 (August 13, 2026) widened the options.

**Do the plugins live in a GitLab repository?** Use the bare repo URL. Version 2.1.232 made bare `gitlab.com` URLs clone like `github.com` URLs, including repositories in nested subgroups. Hints about clone authentication failures began naming the git host actually in use.

**Does a local program know where the plugin directory is?** Use a `command` source, added in 2.1.229. A local command, an IDE for example, prints the plugin directory. Claude Code resolves it again each session and applies the result without a restart. To use the directory in place, set:

```
mode: "link"
```

**Which setting name should you write?** Version 2.1.232 began accepting two friendlier aliases.

| Alias | Original setting |
|---|---|
| `additionalMarketplaces` | `extraKnownMarketplaces` |
| `allowedMarketplaces` | `strictKnownMarketplaces` |

The aliases date from 2.1.232, so check `claude --version` before relying on them.

**Must you update the marketplace before installing something new?** On 2.1.232 that step became unnecessary. The release made `/plugin install plugin@marketplace` refresh the marketplace before installing, which lets a newly published plugin install with no manual marketplace update.